**Timeline: how Twilio's Feature Factory went from supervised to headless**

The Feature Factory is a self-learning development system that Twilio Director of Product Michael Carpenter built with Claude Code. It runs an idea through pipeline phases handled by specialized subagents. Carpenter said the move from approving every step by hand to autonomous operation took 23 design decisions and 40 days.

**Day one.** A human approval gate followed every pipeline phase, which meant six interruptions per feature.

**Day four.** Carpenter added collaboration guidelines to CLAUDE.md, the project's instruction file: "We are collaborators working together on technical problems. Communication should be direct, professional, and collegial. It's encouraged to push back with evidence when you disagree." He never revised the passage, and he later called it the most important instruction in the entire project.

**On the way to autonomy (Carpenter gave an order for these steps but no dates).**

1. Stall detection came from a survey of other autonomous coding systems, in which he found that nobody relied on fixed turn limits. The pattern detection he built reads the same tool called three times with the same input as a stall, alternating patterns as oscillation, and no file changes as idle.
2. Safety floors then replaced infinite budget defaults.
3. Sandbox mode followed, for isolation.
4. Phase retry was added after that, to preserve partial progress when an agent hit its turn limit.

**By day 45.** The system ran headless, meaning that no human was in the loop. It placed real phone calls and carried out real validation.